**New to this. I have a report and a team meeting coming up. What happens if I hand the report to Claude through the Orion plugin?**

Report review is one of the uses Orion lists for its plugin, which connects Claude to Orion Connect (Orion's portfolio accounting solution) and Redtail (Orion's CRM). You point Claude at a report, and you get two things in return. The notable activity in the report is called out, and talking points are prepared. Orion describes those talking points as ready for your next client or team conversation, so an internal team meeting like yours is a use the plugin is described as covering.